Before a Monday meeting, a compliance manager at an insurer needs to tell his team which proposed rules are urgent and which can wait. Running `/regulatory-legal:comments` with no argument, from the regulatory-legal plugin in Anthropic's claude-for-legal repository, gives the default view: a dated "Comment Period Tracker" in three sections. The first lists deadlines less than 14 days away, with columns for ID, Regulation, Deadline, Days left, Decision and Owner. The second lists open periods with more than 14 days left in the same table. The third, "Recently decided", shows ID, Regulation, Decision and Rationale. A closing line gives two counts that he can read out at the meeting:

```markdown
**Total open:** [N]  **Undecided with deadline <30 days:** [N]
```